**Q: One of our Slack channels doesn't seem to have the Claude Tag settings that I expected, and I can't work out where its values come from. Is there a way to check through the API?**

There is. Through the Claude Tag API, read what applies in that channel. The result shows each setting and where it comes from, so you can trace an unexpected value to its origin.

The API is in beta and available to Claude Enterprise organizations only. Send an Enterprise Admin API key in the `x-api-key` header, along with the beta header:

```text
anthropic-beta: experimental-claude-tag-2026-10-21
```

If you also want to know which settings a change touched, look at the Claude Tag Activity Feed events.